Gareth's generator turns tool definitions into functions that the model can call from a script. It stalls on a vendor's weather server, whose tools never describe the shape of what they return. He is tempted to build an elaborate type-guessing layer.

His host uses programmatic tool calling, the Model Context Protocol (MCP) pattern in which the model writes code that calls tools inside a sandbox. Precise return types come from a tool's `outputSchema`, which is optional, so some servers omit it.

When the schema is absent, the host should prefer the simple path: use a generic type and move on. Gareth can type the return value as `any` or `string` and handle the unstructured output downstream.

That keeps his generator working but does not restore precise types. The real fix is for server authors to provide `outputSchema`, so a request to the vendor is worth sending.